Marguerite, a freelance consultant, has inherited a bicycle retailer's ChatGPT advertising account. She needs to review how the account is set up, see how it has performed, check the product feed and then rework two campaigns.

All four tasks fall under the `openai-ads` skill, part of the OpenAI Ads by Markifact plugin for Claude. The skill works with OpenAI Ads, which are ads in ChatGPT, through Markifact. Its description says to use it for OpenAI Ads reports, account audits, product feeds, pixels and audiences. It also covers creating or changing campaigns, ad groups, ads and budgets.

Marguerite can begin with an account audit and a report, move on to the product feed, and then make her campaign edits. According to the plugin's Claude marketplace listing, every change waits for the user's approval, so those edits go ahead once she approves them.